"Introducing Claude Fable 5" is the Claude Platform page for a pair of models, Claude Fable 5 and Claude Mythos 5. It covers their capabilities, their API changes and their availability stages. The page is at `https://platform.claude.com/docs/en/about-claude/models/introducing-claude-fable-5.md`. The 5.2 versions, Claude Fable 5.2 and Claude Mythos 5.2, are covered on a different page named "What's New in Claude Fable 5.2".